**Making Claude explore files directly in Claude Code**

If you want Claude to read and explore files itself in Claude Code, without handing that work to the built-in `Explore` and `Plan` subagents, you can remove just those two agents. The option exists in Claude Code v2.1.198 and later, and it leaves the other built-in subagents in place. The environment variable to set is:

```text
CLAUDE_CODE_DISABLE_EXPLORE_PLAN_AGENTS=1
```